**Having Claude situate each chunk before indexing**

To give every piece of a split document a short description of its place in the whole, a developer can call Claude once the document has been chunked but before anything enters the retriever database. Each request contains one chunk, the original document, and an instruction to add context. What comes back is a brief snippet "situating" that chunk in the larger text. This extra stage ahead of insertion is the core of contextual retrieval, a technique for retrieval-augmented generation (RAG) pipelines.